A policy researcher at a trade association has an open-ended question about the economy that does not fit a standard report. He is not sure which data tool would handle it, and he needs to be able to show where the answer came from.

In the FXMacroData plugin for Claude, the command for this case is `/macro-research`. It routes a macro research question through the available FXMacroData tools, with provenance, which means evidence of the information's origin. Both halves address his problem: the routing sends the question through the tools, and the provenance covers his need to trace the result. The slash command is written like this:

```
/macro-research
```

Other commands in the plugin have narrower subjects, such as an FX pair or scheduled releases. This one begins from the researcher's own question.